# Briefing: certificates in the Docker MCP tunnel quickstart

An Anthropic MCP tunnel built with `/create-docker-mcp-tunnel` (mcp-tunnels plugin) uses an inner TLS handshake, which the mcp-proxy container terminates with a certificate the user controls. Three files matter: the CA certificate `data/ca.crt`, the server certificate `data/tls.crt` and its key `data/tls.key`.

**The CA.** It is registered on the tunnel in the Claude Console. Without an active certificate, the tunnel does not show in an agent's **+ MCP Server** picker; the other cause of a missing tunnel is the wrong workspace, so the session must be opened in the tunnel's workspace. A CA that is not registered, or was revoked on this tunnel, produces `tls handshake failed ... unknown certificate authority`, and re-uploading `data/ca.crt` resolves it.

**The server certificate.** Its SAN must match `*.<tunnel-domain>`. A mismatch or expiry yields `tls handshake failed ... bad certificate`, and the remedy is to regenerate it using the correct `TUNNEL_DOMAIN`. Validity lasts 90 days. Renewal means re-signing with the same CA, leaving the registered CA unchanged, and replacing `data/tls.crt`. The proxy polls for the file and reloads it without a restart.

**The key.** At mode `0600` the non-root proxy cannot read it and exits with `open /data/tls.key: permission denied`. The command prescribes `chmod 644 data/tls.key`.

**A false alarm.** Testing with `curl https://<proxy>:8080` fails with `wrong version number`, which is expected. The listener speaks plaintext WebSocket, and TLS runs inside the WebSocket stream. Verification should go through a Managed Agent or the Messages API instead.